Deep engine analysis of a tournament game takes a chess coaching app several minutes, so the developer lets Claude keep talking while it runs. The app also has Claude ask another model for guidance on training plans. That setup worked until the background analysis was added, and now requests fail with a 400 error before any analysis has started.

The two features are async tools and the advisor tool on the Claude Messages API, and they can be combined. The advisor's `model` must support async tools whenever the request has the wait tool, a running result (`status: "running"`) or a late result (a later `tool_result` for the same call). Otherwise, the request returns a 400 error. Declaring the wait tool is enough to trigger the rule, which explains the early failure. The developer sets the advisor's `model` to one that supports async tools.